A vending-machine operator stores the prompt and tool list of its restocking assistant as files beside the application code. A nightly job copies them to the live assistant, but it keeps halting on conflict errors because it sends a revision number saved weeks ago.

Here the job owns the configuration, which is the case where Claude Managed Agents suits dropping the check. On an agent update, `version` is optional: when supplied, it must match the agent's current version or the call returns 409. A hand-rolled sync loop, such as a CI script pushing checked-in definitions with `agents.update()` (`POST /v1/agents/{id}`), can omit it so that each push applies unconditionally.

The cost is silence. If a teammate updates the same agent concurrently, the most recent write replaces the other and nobody sees an error. Interactive callers should keep sending `version`, the recommended default.